Async tools on the Claude Messages API let a conversation continue while a call marked `status: "running"` is unfinished, so a user's message can arrive after Claude has ended its turn. What the application sends depends on the results. If none is ready, the user's message goes out as usual and the call stays running. If one is ready, its `tool_result` block goes ahead of the user's text in the same message. Claude Haiku 5.5 is the exception: there the ready result goes in a request of its own.